**When to use Plan Mode in Claude Code**

Plan Mode, the Claude Code mode that researches a request without editing source files, is well suited to three kinds of work: planning complex changes, doing a safe code review, and handling multi-step implementations toward a feature. It fits these tasks because Claude digs into the details of what you want to achieve before executing on any code.